# Review Notes: A Migration Request for Claude Tag

A teammate drafted this Slack message for Claude Tag and asked for a review before posting it:

```text
@Claude look at the export config
```

**Comment 1: this names an activity.** "Look at" gives Claude no end state that it can verify, so expect an open-ended report. Open with the verifiable outcome and leave the steps to Claude. Here the outcome is a config that has been migrated to the new schema.

**Comment 2: the stakes call for more detail.** A mistake in this migration would be costly to undo, so write constraints of three kinds: the rules that the change must respect, the checks that count as verification, and the areas that are off limits.

Suggested revision:

```text
@Claude migrate the export config to the new schema. Hard rules: no behavior change, don't touch the billing module, and every old config key keeps working as an alias. Done means the full test suite passes, not only the export tests.
```

"No behavior change" and the alias requirement are rules, the billing module is the off-limits area, and the full test suite is the verification.

**Comment 3: "Hard rules" is not a lock.** Everything typed to Claude enters its working context, where it can be forgotten or overridden. The billing line steers Claude, but it does not restrict Claude from editing that module. If an action must not happen, enforce that outside the conversation with controls such as repository permissions, branch protection rules and required checks.